`zoomSdk.runRenderingContext(options)` is a method in the Layers APIs of the Zoom Apps SDK (`@zoom/appssdk`). Its options object has a `view` field, whose value is either `'immersive'` or `'camera'`. The same category holds `zoomSdk.closeRenderingContext()`, which is called with no arguments, so no view is named when closing.

```javascript
await zoomSdk.runRenderingContext({ view: 'immersive' }); // or 'camera'
await zoomSdk.closeRenderingContext();
```